A gym chain's head office hands a contractor a Claude API key for a class-description writer, with a note: the key isn't limited to a single workspace, and here is the ID to use, starting with `wrkspc_`. The contractor, working in TypeScript, is unsure where that ID belongs and tries the request body first.

It belongs in a header named `anthropic-workspace-id`, which exists for keys that are not scoped to one workspace. Its value is the workspace ID, in the form `wrkspc_...`. The Claude API TypeScript SDK takes it through the `defaultHeaders` option when the client is constructed:

```typescript
import Anthropic from "@anthropic-ai/sdk";

const client = new Anthropic({
  defaultHeaders: { "anthropic-workspace-id": "wrkspc_..." },
});
```

No `apiKey` appears here, so the key itself is still resolved from the environment, for example from `ANTHROPIC_API_KEY`. The contractor replaces the placeholder with the full ID from the note.